**Four mistaken assumptions about Anthropic-defined tools in the Go SDK**

Anthropic-defined tools are ready-made tools for the Claude API, such as web search, web fetch, bash and code execution. These beliefs about them do not hold in the Anthropic Go SDK.

*"I have to fill in `Name` and `Type` by hand."* For most of these tools you don't. The two fields are `constant.*` types, so their zero value already marshals correctly, and `&anthropic.ToolBash20250124Param{}` needs nothing inside the braces. The opposite belief, that empty braces always work, is wrong too. The tool-search params define `Type` as a string enum, and you must set it.

*"My program has to run every tool that it declares."* Web search and code execution are server-executed:

```go
Tools: []anthropic.ToolUnionParam{
    {OfWebSearchTool20260318: &anthropic.WebSearchTool20260318Param{}},
    {OfCodeExecutionTool20260120: &anthropic.CodeExecutionTool20260120Param{}},
},
```

Local handling of `tool_use` is needed for the client-executed tools, bash and text editor.

*"Code execution output has one block type."* `CodeExecutionTool20260521Param` returns `BashCodeExecutionToolResultBlock`, yet the output can arrive as a `CodeExecutionToolResultBlock` when a second tool in the request includes code execution in its `AllowedCallers`. You can meet this without configuring anything, since `web_search_20260209` and later versions include it by default. A type switch over the response should have a case for each.

*"Web fetch gives me no control over its cache."* `WebFetchTool20260318Param` has a `UseCache` field, and a false value bypasses the cache:

```go
&anthropic.WebFetchTool20260318Param{UseCache: anthropic.Bool(false)}
```